**Moving a Ruby app onto Microsoft Foundry**

Arjun's company buys its AI services through Microsoft, and he has been asked to move a Ruby application that uses Claude onto Microsoft Foundry. He expects to rewrite every call.

Most calls can stay. The Anthropic Ruby SDK includes `Anthropic::FoundryClient`, which talks to Claude in Microsoft Foundry and has the same interface as `Anthropic::Client`. He swaps the constructor, and methods such as `messages.create` keep their shape:

```ruby
anthropic = Anthropic::FoundryClient.new(
  resource: "example-resource",
  api_key: "my-foundry-api-key"
)
```

Two exceptions apply: Foundry does not serve the Models API or the Message Batches API, so `FoundryClient` differs from `Anthropic::Client` there. Arjun searches the codebase for uses of those two APIs and finds an overnight job built on Message Batches. That job cannot move over as written, and he plans a different approach for it.